**A company wiki behind a private MCP server**

An agent built with Claude Managed Agents (beta) may need a company wiki that sits behind a private MCP server. Anthropic makes the connection to MCP servers, and one research preview feature, granted by access request, lets it reach private ones. That feature works with either environment option on the Claude API only. Users of Claude Models on Google Cloud (Anthropic managed) or Claude Platform on AWS don't get it, whether the sandbox is cloud or self-hosted. The feature is the MCP tunnel.